**How Claude Code gets access to Asana workspace data**

Secure access to the data in an Asana workspace depends on authenticating as the person who holds the Asana account. For Claude Code, the method is OAuth authentication tied to that user's account. This is the approach taken by the Asana plugin from the Claude plugin marketplace, the integration that lets Claude Code create tasks, search projects and track progress in Asana.